**Parsing an API key listing**

Code that reads an organization's API key listing from the Claude API handles one array, one boolean and two nullable strings. The array of APIKey objects is `data`. The boolean that signals further results in the requested direction is `has_more`. The two IDs that mark the start and end of the page are `first_id` and `last_id`, and either can be null. Together they form the top level of the List API Keys response from `GET /v1/organizations/api_keys`.